A music teacher is preparing a worksheet on recording in Ableton Live for a class of teenagers, and he wants to know where Claude's answers would come from and how far he can trust them.

With the Ableton Knowledge plugin from the Claude marketplace, Claude searches four kinds of material to answer questions about Ableton products: product manuals, official release notes, knowledge base articles and video tutorial transcripts.

The plugin's listing attaches a warning to those answers. Results may be incomplete, outdated or incorrect, and important information should always be verified against official documentation. For the teacher, the practical routine has two steps. He asks Claude his question and lets the plugin search those four kinds of material, then he checks any important step against Ableton's official documentation before it goes on the worksheet.